**Can Claude change financial data in Datarails through the connector?**

Creating, modifying and deleting financial data in Datarails are three actions that Claude's marketplace connector for Datarails never performs. A controller who asks Claude about a budget or forecast through it gets an answer from the existing tables, and nothing in that financial data is added, edited or removed. This read-only design is stated in the listing of the connector, which is named Datarails FinanceOS.